While comparing repositories, a startup founder named Owen spots a badge reading "90% MCP Compliant" on a Model Context Protocol (MCP) SDK and wonders whether that puts it in the top rank.

The badge shows a compliance score as described in SEP-1730, the MCP SDK tiering proposal created on 2025-10-29. Each SDK receives a percentage based on its conformance test results and can display it as a badge. Tier 1 ("fully supported") requires 100% compliance, Tier 2 ("commitment to be fully supported") requires 80%, and Tier 3 ("Experimental") has no minimum.

A score of 90% clears the Tier 2 threshold and falls short of Tier 1. The score alone does not settle the tier, because maintenance and documentation requirements also apply. SEP-1730 is a Final record of the accepted design; Owen should check the current MCP specification for later changes.